A regional manager at a hotel chain chats with a housekeeping agent about the Lisbon property, then picks Porto from a dropdown. The backend tries to swap in Porto's logins by modifying the live conversation, and the request is rejected.

Claude Managed Agents fixes this choice at the start. Logins live in vaults, the platform's credential stores, and a session receives its vaults through `vault_ids` at create time. Session update does not accept the field. The SDK docstring reads: "Not yet supported; requests setting this field are rejected".

The backend has to know the property before it creates the session. When the manager changes the dropdown to a hotel whose vault was not attached, the app creates a new session and passes Porto's vault in `vault_ids` on that create request. No retry of the update will attach it.